**What `server.elicitInput()` and `ctx.elicit()` do with responses**

`server.elicitInput()` in the TypeScript MCP SDK and `ctx.elicit()` in fastmcp both perform elicitation, which asks the user for structured input during a tool call. According to Anthropic's `build-mcp-server` skill, `server.elicitInput()` automatically validates `accept` responses (submitted forms) against the requested schema using Ajv. The fastmcp method returns a typed discriminated union with one member for each possible action:

```
AcceptedElicitation[T] | DeclinedElicitation | CancelledElicitation
```